**Q: Some of our Slack channels have guests in them. Where do I see how Claude Tag treats that case?**

Look at `settings.guest_policy`, which says what Claude does in a channel while a Slack guest is in it. The Anthropic Terraform provider (public beta) exposes it through the `anthropic_beta_claude_tag_slack_channel` data source as a read-only nested attribute with three options: `allow`, `channel_only` and `restrict`. Each option is itself a nested attribute rather than a string value.

The nearest settings level that sets a guest policy decides it, so the policy in force may come from a level above the channel. Read the channel with `include_inherited = true` to see the policy that applies, and check `sources.guest_policy` for the level that it comes from.